**I worked in `~/project/api` on the server last week. Today I opened `~/project` in a Claude Desktop SSH session, ran `/resume`, and got "No Claude Code sessions found in this folder on the host." Shouldn't the parent folder include everything beneath it?**

It doesn't. The `/resume` list in an SSH remote session covers the real path of the folder that you picked, plus that folder's Claude Code worktrees. A session saved for any other folder is missing from the list, even when that folder is a subfolder. The message that you saw is what an empty list reads. Your session was saved for `~/project/api`, so pick that folder, and if the session still isn't listed, another cause is keeping it out.